Customers of a home repair service type three-word complaints into the chat window, and the conversation designer behind it cannot get enough detail to fix anything. She wants to know whether a friendlier manner changes how much people share.

Lyft's experience with Claude speaks to this. Elyse Hovanesian, Product Lead for AI in Support at Lyft, said: "Claude's personality is really what stuck out to me. It felt organic. Our customers were conversing more and opening up about the issues they were having, which then enabled us to solve them better." Her account links three things in order: a personality that felt natural, customers who talked more about their problems, and better solutions as a result. The observation is Hovanesian's, drawn from Lyft's Claude-powered support assistant and reported in Anthropic's Lyft case study.